**Telling the router what each query engine is for**

When the router in the Claude Cookbook's LlamaIndex notebook (March 1, 2024, Python, LLM set to Claude Opus 5.5) handled a summary request, its log noted that the first choice "specifically mentions that it is useful for summarization questions". That wording came from a short text attached to the tool. The other tool's text says it retrieves specific context. Such text is the `description` argument, passed with an existing query engine to `QueryEngineTool.from_defaults`. The vector engine, for example, is wrapped like this:

```python
from llama_index.core.tools.query_engine import QueryEngineTool

vector_tool = QueryEngineTool.from_defaults(
    query_engine=vector_query_engine,
    description="Useful for retrieving specific context from Paul Graham essay on What I Worked On.",
)
```